**Slower searches in exchange for better ordering**

Adding a call to Claude after a hybrid search (vector plus BM25) makes each search take longer, because the retriever cannot finish until Claude responds. In return, search accuracy improves significantly, as Claude judges the candidate documents using its understanding of context and relevance. Claude Academy's "Claude with Amazon Bedrock" course identifies this exchange of latency for accuracy as the trade-off of LLM-based re-ranking.